List Agent Versions, a beta Managed Agents endpoint, has curl examples for the Claude API, for Claude Platform on AWS and for Google Cloud (Anthropic managed). The three differ in URL and authentication, but each one sends the same pair of headers:

```bash
-H 'anthropic-version: 2026-10-21' \
-H 'anthropic-beta: managed-agents-2026-04-01'
```